**Q: I've been adding up `usage` from each Claude Agent SDK result as my total token count. That covers everything, right?**

It doesn't. The `usage` field on a result message covers only the main agent loop, so it isn't a total for the whole tree.

For whole-tree token and cost accounting, read `modelUsage`, which is spelled `model_usage` in the Python SDK. In Python, both `usage` and `model_usage` are typed as optional, so check that the value isn't `None` before using it. Keep `usage` for cases where you want figures for the main loop alone.